**Proxy Mail QA: test inboxes for account emails**

Many apps depend on email to let people in. A new user receives a sign-up message, a returning user receives a login code or a magic link (an emailed link that signs the person in when opened), and someone who has forgotten a password receives a reset message. Proxy Mail QA is a plugin in the Claude marketplace that supplies test inboxes for these four kinds of email: sign-up, login-code, magic-link and password-reset.

Its marketplace listing describes three things the plugin provides. The first is a test email address. The second is the code or link from an incoming message, returned the moment the message arrives. The listing adds that the rest of the email is never returned. The third is an explanation of why an expected email did not come.

The plugin is made up of one connector and six skills. The connector, the component that links to the outside service, is named Proxymail Qa and connects to `api.proxymail.qa`. Each skill is aimed at a particular testing job, and the six are named as follows:

- `account-email-audit`
- `age-and-region-testing`
- `auth-regression-pack`
- `email-delivery-troubleshooting`
- `marketing-email-testing`
- `mobile-sign-up-testing`

The connector's name is written "Proxymail Qa", which differs slightly from the plugin's own name, "Proxy Mail QA".